Claude Mythos models come in three versions, and none is generally open. Claude Mythos 5.2 has a base price of $8 input and $40 output per million tokens (MTok), while Claude Mythos 5.1 and Claude Mythos 5 each cost $10 and $50. Every version offers a 1M-token context window and 128K max output. Only organizations verified through one of Anthropic's verification programs, for instance the Cyber Verification Program, can use them. An organization requests access by applying to the program that covers its use case.